**The Design and Slides switches in the Enterprise Admin Console**

The **Design** and **Slides** switches in the Enterprise Admin Console affect whether designs and slide decks get into a Claude Desktop on third-party (3P) import. A switch whose row shows **Default** sets no key, so it doesn't keep designs or decks out of an import. To set that switch's key to `false`, an administrator turns the switch on, turns it off, and clicks **Save changes**.